The CrowdStrike Falcon Foundry plugin for Claude includes a component called a skill router. Its job is to detect Foundry-related intent and load the right skill before Claude starts working. The plugin has ten specialized skills for building Falcon Foundry apps, and the router handles getting the appropriate one in place first.